Subagent threads stopping along with the primary thread is expected behavior when a multiagent Claude Managed Agents session receives an untargeted stop. Naming no thread does not default to the primary; all threads that are not archived get interrupted, the primary included. The Python SDK call below has that reach because its `user.interrupt` leaves out `session_thread_id`, the identifier that would confine it to one thread:

```python
client.beta.sessions.events.send(
    session.id,
    events=[{"type": "user.interrupt"}],
)
```